**Q: Can Claude Code get a second opinion on its own work, or do I have to wire up another tool?**

No extra tool is needed. Claude Code has a built-in adversarial review step: Claude can start a fresh subagent, which is a separate agent that took no part in producing the output, and have it examine the result from a new perspective. The review is not limited to code, since the subagent can look over other work products as well. You can request it in plain language, for example by telling Claude to use a subagent to review a diff against your plan and to report the gaps it finds.